A volunteer coordinator at a food bank wants to type things like "nudge me about the grant report in six weeks" and have a small Python program handle the rest. Her nephew, who writes the code, is unsure which functions Claude would need.

The reminder project in the Claude Academy course "Claude with Amazon Bedrock" answers this with tool use, in which Claude requests functions that the application runs. The project uses three tools:

- `get_current_datetime` gets the current date and time.
- `add_duration_to_datetime` does date arithmetic, a job Claude isn't perfect at.
- `set_reminder` creates the reminder. The provided version only prints output, though it could be extended to a real reminder system.

He passes the three JSON schemas to Claude in one tools array and gives each tool name its own branch in the `run_tool` routing function.